**Quick list, please: valid values for `inference.provider` in self-hosted Claude Managed Agents, and the credential for each?**

There are five. The setting decides where a self-hosted Claude Managed Agents server sends model calls, and each value comes with its own form of authentication:

- `anthropic` targets the Claude API and authenticates with `ANTHROPIC_API_KEY`. It is the default.
- `bedrock` targets Amazon Bedrock and uses your AWS credential.
- `vertex` targets Claude Models on Google Cloud (Google managed) and uses Google Application Default Credentials.
- `foundry` targets Microsoft Foundry and uses either a Foundry API key or Microsoft Entra ID.
- `gateway` targets a model gateway that you run and uses a key or token that the gateway accepts.

For Google Cloud, the value to type is `vertex`, even though the product name doesn't contain that word.